"Round the totals to whole dollars" is an afterthought that a museum's gift-shop reporting tool wants to slip in alongside the sales rows it is handing back to Claude's waiting script.

That instruction has no place in that message. With programmatic tool calling on the Claude API, Claude Opus 5.6 runs code in a code execution container (`code_execution_20260120` or later) and pauses when the code calls one of your tools. While such calls are pending, the user message answering them may hold `tool_result` blocks and nothing else, so a `text` block is not allowed beside them. A valid message for the gift shop looks like this:

```json
{
  "role": "user",
  "content": [
    {
      "type": "tool_result",
      "tool_use_id": "toolu_def456",
      "content": "[{\"customer_id\": \"C1\", \"revenue\": 45000}]"
    }
  ]
}
```